A travel-booking chatbot on the Claude API pays for quick replies, and its developer wants to know what happens to speed and cost when the first model declines a question and a second model answers.

Server-side fallback, where the API itself retries a refused request on another model, has a rule for this. The fallback attempt runs at fast speed, and is billed at fast speed, when two things hold: the request sets `speed: "fast"`, and the developer has fast mode on the fallback model. If either is missing, the attempt runs at standard speed. It also runs at standard speed when the fast mode rate limit for that fallback model is reached.

The rule is only a default. Each fallback entry, meaning each named model in the fallback list, can carry its own `speed`, and that value overrides it.